`trials_details` belongs to the Clinical Trials MCP connector, one of four connectors covered by the Healthcare MCP Tool Reference in Anthropic's Prior Authorization Review Skill. It gets comprehensive details for a specific trial, which is identified by its NCT ID. Those details include the eligibility criteria, the outcomes, the study design and contact information.